**Q: I assumed Claude Managed Agents is 5-series only. Do any Claude 4 models still qualify?**

Six of them do. The Claude Managed Agents beta supports these Claude 4-series model IDs:

- Opus: `claude-opus-4-8`, `claude-opus-4-7`, `claude-opus-4-6` and `claude-opus-4-5-20251101`
- Sonnet: `claude-sonnet-4-6`
- Haiku: `claude-haiku-4-5-20251001`

Two of these IDs carry a date suffix, `claude-opus-4-5-20251101` and `claude-haiku-4-5-20251001`, and the other four have none. Copy them exactly as listed. The model is part of the agent's definition, so in the Python SDK the ID goes in the `model` argument of `client.beta.agents.create`, for example `model="claude-sonnet-4-6"`.